**We manage our Claude Enterprise MCP tunnel through Argo CD. I figured I'd just commit the corrected tunnel ID and let it sync. Any problem with that?**

Yes. Automated sync deploys each edit immediately, and the correction procedure requires you to edit the wrong domain or ID without deploying it yet. Turn off automated sync before you touch the value.

Argo CD installs have one more preparation step: record the current value of `setup.skip`, then set `setup.skip` to `false`.

With both done, have an Owner read the values from the correct tunnel's page in claude.ai, and change `tunnel.id` or `tunnel.domain` in your values. Deployment comes later, after you've obtained any credentials the correct tunnel requires.